On night shifts, the network technicians at a regional internet provider paste router logs into a terminal tool and ask Claude what went wrong. The tool's author, working in TypeScript, pushes every chunk of the reply into an array and prints the joined string at the end, so the technician stares at an empty prompt until the whole explanation is done.

The Claude API's TypeScript SDK already delivers the reply in pieces through `client.messages.stream()`. Each piece of text is a delta, carried in a `content_block_delta` event of type `text_delta`. Writing every delta with `process.stdout.write()` flushes it, so it is displayed immediately:

```typescript
import Anthropic from "@anthropic-ai/sdk";

const client = new Anthropic();

const stream = client.messages.stream({
  model: "claude-opus-5-6",
  max_tokens: 64000,
  messages: [{ role: "user", content: "Explain this router log: ..." }],
});

for await (const event of stream) {
  if (
    event.type === "content_block_delta" &&
    event.delta.type === "text_delta"
  ) {
    process.stdout.write(event.delta.text);
  }
}
```

The array goes away, and the explanation appears on screen as it arrives.